**Getting a Python project ready for Managed Agents**

A developer at a property management firm wants an agent that sorts maintenance tickets. She has searched the package index for a separate "agents" library and is unsure which result is the right one.

She needs the Anthropic Python SDK, which is the library used for Managed Agents on Claude Platform. Its package name is `anthropic`:

```bash
pip install anthropic
```

The module is imported under the same name:

```python
import anthropic

client = anthropic.Anthropic()
```

The Managed Agents calls sit under the client's `beta` namespace. `client.beta.environments.create` makes an environment, `client.beta.agents.create` makes the reusable agent, and `client.beta.sessions.create` starts a session that uses both. With that one install and one import, her ticket-sorting project can make all three calls.